Whether a value proposition is both written down and actually used decides how much confidence it receives in Tribe AI's Brand Voice plugin for Claude Cowork. Official documentation combined with consistent use in sales conversations yields High. Having only one of the two, either documentation without observed practice or observed practice without documentation, yields Medium. Material pulled from one call or one pitch deck yields Low. The plugin's confidence scoring guide applies this scale to the guideline section called the Messaging Framework.